**My app mirrors the Zoom meeting chat in its own panel. When a message disappears, can I learn which one it was and who removed it?**

You can learn both. The Zoom Meeting SDK calls `onChatMsgDeleteNotification(const zchar_t* msgID, SDKChatMessageDeleteType deleteBy)` when a chat message is deleted. The first argument identifies the message and the second says how it was deleted. In the Windows chat example of the Zoom plugin for Claude (anthropics/knowledge-work-plugins), the handler prints the message ID and then switches on three values of `deleteBy`. `SDKChatMessageDeleteType_By_Self` means the sender deleted it, `SDKChatMessageDeleteType_By_Host` means the host did, and `SDKChatMessageDeleteType_By_DLP` means it was deleted by DLP policy.